Writing an infrastructure-as-code module, Kenji sketches the usual four operations (create, read, update, destroy) for the key and bucket settings that his company uses with Claude on Google Cloud's Agent Platform.

Two of them have no counterpart in the Claude API's beta Google-managed project data controls. An organization has exactly one `BetaGoogleManagedProjectDataControls` object for each Google Cloud project that it has proved it owns. The object can be read and updated, but it cannot be created or deleted. Its `type` is always `google_managed_project_data_controls`, and it carries `cmek` (encryption keys per region), `project_number` and `storage` (buckets per region).

Kenji therefore models it as an existing object with no create or destroy step. He reads it like this:

```http
GET /v1/organizations/providers/google/projects/123456789012/data_controls
anthropic-beta: google-managed-data-controls-2026-09-01
```